# How to alert one user when Claude needs attention in a Claude Desktop SSH session

In a Claude Desktop SSH remote session, the Claude Code engine runs on the remote host and keeps working while the user's device sleeps or the app is closed. Hooks are commands that the engine runs on that host. They can tell the user that a turn (Claude's work until it finishes responding) is waiting at a permission prompt, has finished, or has failed with an API error. They also run while Claude Desktop is disconnected.

**1. Put an alert script on the host.** The engine runs it as the SSH user and sends the event as JSON on standard input. Fields include `hook_event_name`, `session_id`, and `cwd`. A `Stop` event also contains Claude's last message, so pass along only the fields that the alert needs. Make the script print nothing and exit with code 0, because the output and exit code of a `Stop` hook can keep the turn going.

**2. Register the hooks.** Before the user starts the session, add this `hooks` key to the SSH user's `~/.claude/settings.json` on the host, and replace `/path/to/alert-user.sh` with the script's path:

```json
{
  "hooks": {
    "Notification": [
      {
        "matcher": "permission_prompt",
        "hooks": [{ "type": "command", "command": "/path/to/alert-user.sh" }]
      }
    ],
    "Stop": [
      { "hooks": [{ "type": "command", "command": "/path/to/alert-user.sh" }] }
    ],
    "StopFailure": [
      { "hooks": [{ "type": "command", "command": "/path/to/alert-user.sh" }] }
    ]
  }
}
```

**3. Test it.** Ask the user to start a remote session on the host and send a message. The script should run when Claude finishes responding.